A document summarizer keeps a hand-edited config file listing how much text each Claude model can read and write. Whenever the team adds a model, someone copies numbers into the file, and mistakes slip in. The Models API on Claude Platform replaces that file by letting code query token limits and model capabilities directly.

The relevant call is the List Models endpoint, the `models/list` method in the API reference. For every available model, the response includes:

- `max_input_tokens` and `max_tokens`, the token limit fields
- `capabilities`, an object reporting what the model supports, with entries such as `server_tools` and `async_tools`

The summarizer can fetch the list, look up the chosen model, and use those values when deciding how to size its requests. The API reference gives the endpoint's parameters and its full response.